**Porting a commit-message tool away from raw HTTP**

A command-line tool writes Git commit messages by posting diffs to the Claude API with a plain HTTP client. Sixty lines of it deal with catching failures, sleeping and trying again. While moving the tool to Anthropic's Python SDK, the maintainer wonders whether all of that has to be carried over.

Much of it is already built in. The Anthropic SDKs retry 429 (rate limit) and 5xx (server-side) responses automatically, using exponential backoff, in which the delay grows with each attempt. The setting that governs the count is `max_retries`, and its default is 2.

One kind of 429 is beyond the reach of any retry. When the organization has reached its usage tier's monthly spend cap, calls keep failing until access resumes. That response has no `retry-after` header, and on the Messages API `error.details.error_code` is `enforced_spend_limit_reached`. The tool should report that case to the user and stop.